Marisol leads IT for a regional furniture retailer. Store staff take calls on Zoom Phone, the help desk works in Zoom Contact Center, and she wants live streams from both. She needs to know what kind of app each requires and which notifications to expect.

Both products support RTMS, according to the RTMS webhooks reference in the partner-built Zoom plugin (anthropics/knowledge-work-plugins). Zoom Contact Center uses events matching `contactcenter.rtms_*` for both start and stop, with a Contact Center App. Zoom Phone uses `phone.rtms_*` events with a General App, the same app type that meetings and webinars use.

The reference does not name the payload ID for either product and says "See Zoom docs" instead. Marisol should look it up in Zoom's documentation, such as the event reference at https://developers.zoom.us/docs/rtms/event-reference/.